A second signature has been announced, yet the key list that an auction marketplace's developer polls each day shows no second key. He suspects that his request is wrong.

The request may be fine. Anthropic can change the keys of the Access Transparency transparency log (beta, Claude Platform Compliance API) in two ways. It can rotate a key, where a new key replaces the old one, or it can add a key beside the current one. An added key is listed in `log_keys` from `GET /v1/compliance/transparency_log/keys` only after it starts signing. A planned rotation differs, since its new key is listed beforehand.

The `ml_dsa_65` key with hash `acf4766b` is an added key: it signs alongside the ECDSA key `1dff5fe4` from February 5, 2027. Advance notice comes from Anthropic's published key fingerprints table, which announces a planned new key at least 30 days before its first checkpoint signature.